**Our product lead objected to a single pilot grade. Can I log it as an outlier and start the full eval of our Claude agent?**

No. One pilot case that the app's owner would have scored differently is enough to call the rubric unfinished. Revise the rubric, run the grader on a fresh batch of cases, and show the lead those grades next to their outputs. Repeat that loop until the lead's judgment and the grader's scores line up.

Agreement on a batch isn't quite the end of it. The version of the rubric you intend to keep still needs an explicit yes from the owner before the grading method counts as approved.